To get recurring checks against a specification while Claude Fable 5 works through a long task, the prompt needs to name an interval, call for a checking method, and bring in subagents as verifiers. Separate subagents with fresh context tend to do this better than self-critique. One recommended self-verification instruction covers all three elements, once you fill in the brackets:

```text
Establish a method for checking your own work at an interval of [X] as you build. Run this every [X interval], verifying your work with subagents against the specification.
```